Lucía, a robotics teacher, is finishing the firmware for a bonded Bluetooth gadget that connects to Claude's desktop app. She wants to know what the gadget should do when a student removes it from the app, so that the next pairing starts clean.

The Hardware Buddy BLE protocol, documented in REFERENCE.md of anthropics/claude-desktop-buddy, has a command for this. When the user clicks **Forget**, the desktop app sends `unpair`. The device handles it by erasing its stored bonds, the pairing records kept from earlier connections, and then acknowledges it like any other command:

```
desktop:  {"cmd":"unpair"}
device:   {"ack":"unpair","ok":true}
```

Erasing the bonds is the device's job, and its purpose is that the next pairing shows a fresh passkey. If the device couldn't carry out the command, the protocol's general ack rule applies: it sets `ok:false` and optionally adds `error:"..."`.